A company sells a white-label help-center bot to other businesses and also uses it in-house. Its developer has two open questions about running Claude's most capable models with zero retention: which contract governs it, and whether the client businesses can have it too.

Enterprise Frontier Safeguards (EFS) is in beta and is available under the organization's agreement with Anthropic, such as the Internal use only terms, the Commercial Terms of Service, and the Service Specific Terms.

In-house use and customer use follow different paths. For its own use on Claude Platform, the company applies if needed, and once Anthropic confirms eligibility, an Organization Admin accepts the terms on the Programs page in the Claude Console. To extend EFS to client businesses, it starts with the separate guide titled "Offer Enterprise Frontier Safeguards to your customers."